**`v1alpha1` in either check means migrate**

`v1alpha1` is the Agent Sandbox add-on API that automatic upgrades on Google Kubernetes Engine (GKE) replace with `v1beta1`. Self-hosted Claude Managed Agents sandboxes must migrate if that version turns up in either of two places. The first is the stored versions of the cluster's Agent Sandbox custom resource definitions (CRDs). The second is the API version of the `SandboxTemplate` object in this command's output:

```bash
helm get manifest cma --namespace cma
```

Repeat the Helm check for every environment, substituting its own Helm release and namespace.